`DestroyZoomVideoSDKObj()` destroys the SDK object and is the last of four shutdown steps in a Zoom Video SDK for Windows application. Before it, the app leaves the session if it is in one, waits for the `onSessionLeave` callback while processing messages, and calls `sdk->cleanup()`. The Zoom plugin's troubleshooting guide (anthropics/knowledge-work-plugins) says that a crash on exit comes from an incorrect cleanup order.

```cpp
void Cleanup() {
    // 1. Leave session first
    if (sdk->isInSession()) {
        sdk->leaveSession(false);
    }
    
    // 2. Wait for onSessionLeave callback
    // (process messages while waiting)
    
    // 3. Cleanup SDK
    sdk->cleanup();
    
    // 4. Destroy SDK object
    DestroyZoomVideoSDKObj();
}
```